**Q: How many technical indicators does the Alpha Vantage MCP Server have? I need more than RSI and MACD.**

The Alpha Vantage MCP Server in the Claude marketplace offers 50+ technical indicators. Besides RSI (relative strength index) and MACD (moving average convergence/divergence), the listing names moving averages, Bollinger Bands and VWAP (volume-weighted average price). Its indicator tools include `AD`, `ADOSC`, `ADX`, `ADXR`, `APO`, `AROON`, `AROONOSC`, `ATR`, `BBANDS`, `BOP`, `CCI` and `CMO`. Those twelve tool names are a sample of the 50+ indicators.